A platform lead sees Claude run tools for her developers and cannot tell whether those actions pause for the company's approval service, or whether only the typed prompts do.

She can read the answer from the Compliance API with GET `/v1/compliance/organizations/{organization_id}/settings`. The `inference_hooks_configuration` setting covers Inference hooks, which ask the organization's endpoint for verdicts. Three booleans work together:

- `enabled` says whether the endpoint is asked for verdicts.
- `validate_prompts` says whether prompts are inspected while `enabled` is true.
- `validate_tool_calls` says whether the tool calls of an inspected request also wait for a verdict before they run.

Tool call checking depends on prompt checking: `validate_tool_calls` is false while `validate_prompts` is false. It also concerns only inspected requests. The whole setting is present only while `inference_hooks_enabled` is true and an endpoint has been saved. If she does not find it, no prompt is inspected.